**I'm parsing the response from `GET /v1/organizations/analytics/plugins` in the Claude API. What's at the top level, and how can I tell when I've fetched everything?**

Get Plugin Usage puts two fields at the top level of its response. The first, `data`, is an array of `AnalyticsPluginActivity` rows that hold the plugin metrics. The second, `next_page`, is either a string or null. As a string it is an opaque cursor, meaning you don't interpret it: you pass it back unchanged in the `page` query parameter to fetch the following page. Once `next_page` comes back null, no more results remain and your loop can end.